**Am I the one who's supposed to spot six-fingered hands in QuickDesign edits? I assumed Claude passes along whatever comes back.**

That assumption is mistaken. The QuickDesign skill makes a self-check Claude's job before you're asked anything. According to the skill, banana (Nano Banana) and other image-edit models routinely produce anatomical glitches: severed wrists, floating hands, six-fingered grips, double earrings on one ear, mismatched eyes, distorted mouths and props phasing through hands. Claude is told to inspect the rendered image with the Read tool before surfacing it for approval. If something is clearly broken, it should regenerate immediately without asking, at about 12 credits, and show you the image only when it's reasonably confident that the result is clean.